User Profiles is the API on Claude Platform for profiles of a developer's end customers, meaning the customers of the product built on Claude. It stands apart from the Admin API. The Admin API, served under `https://api.anthropic.com/v1/organizations/*`, manages the Anthropic organization: its members, roles, invites, workspaces and keys. End-customer profiles are not one of those Admin API resources.